Timing matters when attaching names to file, project document or artifact records from the Claude Compliance API Activity Feed: once the item is deleted, its name or title can no longer be retrieved. Activities lacking an item ID cannot be resolved either. While the item exists, take the `claude_artifact_version_*`, `claude_proj_doc_*` or `claude_file_*` ID from the activity and send it to the corresponding metadata endpoint. The request must use a Compliance Access Key that holds the `read:compliance_user_data` scope.